# Five mistakes in format control, with their fixes

Each entry concerns the Claude Messages API. A prefill is an `assistant` message written by the developer and placed last in `messages`, and only Claude 4.5 and earlier models accept one.

**Stacking a prefill on structured outputs.** Structured outputs already make the response conform to a JSON schema. Adding a prefill such as `{` doesn't reinforce them: on Claude 4.5 and earlier models, a prefill together with `output_config.format` gets a 400 error. Pick one technique.

**Ending the prefill with a space or newline.** On the same models, trailing whitespace also draws a 400 error. In both cases the error's `message` tells which rule was broken.

**Expecting thinking alongside a prefill.** On those models, setting `thinking.type` to `enabled` passes without complaint, but the API treats thinking as off and the response lacks a `thinking` block.

**Assuming that an `enum` fixes letter case.** An `enum` in the schema restricts a value to the listed options, with capitalization as the exception on Claude 5.5 and earlier models.

**Reading the first block and trusting it.** `claude-opus-5-6` thinks by default, so a `thinking` block with a `signature` can precede the `text` block, or be absent when a simple question leads Claude to skip thinking. A system prompt instruction also gives no guarantee about how the reply begins. This Python SDK code, where `message` is the response, handles both problems for a three-option question:

```python
answer = next(
    (block.text.strip() for block in message.content if block.type == "text"), None
)
if answer not in ("A", "B", "C"):
    raise ValueError(f"Unexpected answer: {answer}")
```

It selects by `type`, trims whitespace, and rejects anything other than an allowed letter.